A pilot has ended, and Darius wants a user profile for Claude on Google Cloud's Agent Platform to stop using his team's own Cloud Storage buckets. His first idea is to loop over the regions and clear each bucket separately.

The loop runs into a rule, because the customer-owned storage control requires a bucket in at least one region while it is on. The Claude API's beta endpoint Update Google-Managed Data Controls offers a direct route. He posts this body to `/v1/user_profiles/{user_profile_id}/providers/google/data_controls`:

```json
{"storage": {"type": "disabled"}}
```

That one request switches the storage control off and removes the bucket of every region. The other form, `"storage": {"type": "enabled"}`, has two uses: it turns the control on, and it changes the buckets while the control is already on. Darius would use it if a later pilot needed his buckets again.